To make debugging easier, a developer on a parcel-tracking service stamps a random tracking code for each request onto the first line of the text sent to Claude. Soon afterward, the long shipping FAQ beneath it is no longer being reused from one call to the next.

The stamp is the cause. Prompt caching in the Claude API keys on the exact bytes of the prompt up to each `cache_control` breakpoint, the marker ending a cacheable prefix. A value that differs on every request gives each call a different prefix from that point on. Timestamps, UUIDs and random IDs all fall in this category.

There are two remedies. The developer can eliminate the value from the prompt, which suits a code that only the logs need. If Claude has to see it, it moves to the very end of the prompt, so the FAQ ahead of it stays byte-identical.